**Which links get confirmed and which open at once**

An MCP App's link to `https://example.com.attacker.net` meets Claude's confirmation modal because its hostname differs from any trusted one. So does `http://example.com` (not HTTPS) and `https://blog.example.com` (unlisted subdomain). Meanwhile `https://example.com/pricing`, `https://docs.example.com/getting-started?ref=claude` and, outside Claude Desktop, `example-app://open/project/123` open right away when a user gesture precedes the `ui/open-link` request. These results follow from a directory connector with this list:

```text
https://example.com
https://docs.example.com
example-app
```

The list lives in the **Allowed link URIs** field of the Connectors Directory listing.